**Someone opened an event stream with an SSO token on our self-hosted Claude Managed Agents server. Does it stay connected until we restart?**

No. A stream opened with a single sign-on token ends a minute after that token expires, so it closes without a restart. Allow for that extra minute when you work out how long the stream could have been open.

You may be thinking of a different case. Streams opened with a leaked key or a worker token can stay open until you restart the servers. The distinction is worth checking before you act, because a restart erases a server that has no database.